**Changing the model in Claude Desktop versus the terminal**

If you use Claude Code from the "Code" tab in Claude Desktop, the method to reach for when changing models is the `/model` command, because it covers the desktop app as well as the terminal. People who run Claude Code in a terminal have all three options. They can type `/model` too, or use the two methods that apply to terminal sessions: starting with `claude --model` and a model ID, or exporting `ANTHROPIC_MODEL` in a shell config file.